**Q: From what I've heard, in these K–2 science plans the teacher doesn't give the answer even during the class discussion. Is that so? And how does the lesson wrap up?**

That's right. In the K–2 structure of Anthropic's `k12-lesson-plan-creation` skill, the teacher facilitates the Sensemaking Discussion (10 min) using students' observations as raw material and does not reveal the explanation; students construct it. In Model/Representation (5–10 min), students draw a model of what they think is happening, covering what they can see and what they can't see but infer. Classes treated as OSE-confirmed (using OpenSciEd) update a class consensus model displayed on the wall. The Exit Ticket (3–5 min) is one drawing or oral prompt: "Draw what you think is happening and tell me why."